**New to this. What should I have ready before starting self-hosted Claude Managed Agents with Docker Compose? I already have `docker-compose` installed.**

That older standalone command isn't the one to use. You need the latest version of Docker Engine with the Compose plugin, which you invoke as `docker compose` with a space. The other software and credentials to gather are these:

- The release archive. Your Anthropic account team handles requests for access to the download.
- A Claude API key, created in the Claude Console. The server uses it to make model calls.
- `openssl`, on the machine where Docker runs. It generates the secrets in the stack's `.env` file.
- The `ant` CLI, on that same machine. You use it to create an agent and chat with it.